**New to Claude here. Where do I pick which model I'm talking to?**

Look next to the send button in your Claude chat. The currently selected model and its effort level (how much thinking Claude applies to a response) are displayed there, both in a chat you have just started and in an existing one that you open. Click the model name and choose the Claude model you'd like to chat with instead. If the one you want isn't in the first list, click "More models" to view additional options. The switch takes effect starting with Claude's next response.